A pub-trivia company runs two Claude tools: one drafts answer keys, the other gives players hints. The developer added the hint tool's service account to a workspace of its own and left the answer keys in the Default Workspace, expecting them to be out of reach. They aren't. On Claude Platform, every service account, and every user whose organization role allows API access, can use the Default Workspace in addition to any workspace they are added to. Files uploaded with the Files API are open to any API key with access to their workspace.

The fix is to upload the answer keys to a separate workspace and access them only with keys scoped to that workspace. Any Files API content that must stay separate belongs in its own workspace in the same way, never in the Default Workspace.